# How to run Claude documentation samples with a Developer API key

The code samples in the Claude Platform docs can be run with a Developer API key, the secret you create in the Claude Console for calling Claude. Follow these steps.

1. **Set the variable.** Put your key in the `ANTHROPIC_API_KEY` environment variable.

2. **Identify the kind of sample.** SDK samples, CLI samples, and cURL samples that send `x-api-key` already read `ANTHROPIC_API_KEY`, so their authentication needs no edit. Some cURL samples rely on CLI sign-in, and you can recognize them by this header:

   ```
   Authorization: Bearer $(ant auth print-credentials --access-token)
   ```

   Replace it with:

   ```
   Authorization: Bearer $ANTHROPIC_API_KEY
   ```

3. **Check the key's scope.** A key is scoped either to one workspace or to the organization. If yours is scoped to the organization, add an `anthropic-workspace-id` header to every Claude API sample, because each such request has to say which workspace it uses. Don't add that header to Admin API requests, since they refuse it.

4. **Look up the ID if step 3 applies.** Open the Workspaces page in the Claude Console (`platform.claude.com/settings/workspaces`) and copy the `wrkspc_` value from the **ID** column. The default workspace is listed there as well. You can also call List Workspaces in the Admin API, but pass `include_default=true` if the default workspace is the one you need, because it is otherwise omitted.